Three jobs fall to an app each time a visitor chooses Claude on its login page. It directs the visitor to Claude, trades the code that comes back for an ID token, and looks up the account or makes one. The app must also give each account a second login method, since certain Claude Enterprise organization members can't use Claude to sign in, including some who registered with it before. The control that triggers these jobs is the Claude sign-in button from signing in with Claude (beta).